**How long after `idle` should I sleep before deleting a Claude Managed Agents session, so the last output file isn't lost?**

Check for the file instead of relying on a timer. In Claude Managed Agents (beta), an output file written at the end of the last turn can take a few seconds after the session goes `idle` to appear in the session's file list, so a listing taken immediately may not include it. Look at the file list until every file you expect is there, download them, and delete only afterward. The order matters because deletion is permanent, and files the session produced are removed along with its filesystem.